**`CLAUDE_CODE_DISABLE_POWERSHELL_CMD_RM_DENY`**

`CLAUDE_CODE_DISABLE_POWERSHELL_CMD_RM_DENY=1` turns off the Claude Code check that denies `rd`, `rmdir`, `del` and `erase` on system paths when Claude runs them through `cmd` from the PowerShell tool. That check exists in v2.1.283 or later. Set the variable in the environment that launches Claude Code, since it is ignored in a settings file's `env` block:

```powershell
$env:CLAUDE_CODE_DISABLE_POWERSHELL_CMD_RM_DENY = "1"
claude
```

The variable does not affect `Remove-Item`, which stays denied on a system path, such as a drive root or your home directory.